**Q: I assume cleaning up old prompts saves a few tokens but costs you some accuracy. Is that what Anthropic saw with prompt-audit?**

No, accuracy went up. Anthropic tested a migration from Opus 4.8 to Opus 5.5 on a customer support benchmark, using six prompts that each had one anti-pattern planted in them, such as "verify twice" or a mandatory six-step procedure. After switching the model, it ran this Claude Code command once per prompt:

```
/claude-api prompt-audit
```

The audit removed the anti-patterns and cut cost by an additional 9%, on top of the roughly 18% saved by the model switch itself. The savings came from eliminating extra tool calls and duplicated reasoning. Accuracy on Opus 5.5 rose by around 2 percentage points at the same time.